**Pre-call briefs and pipeline digests in Slack**

A sales rep preparing for a call can get a brief from Claude in Slack, a customer success manager can ask about an account and get the answer in-thread, and the team can receive a pipeline digest each week. An admin has to link a go-to-market tool to the channel first, namely Salesforce, HubSpot or Gong. In Claude Tag, which is Claude in Slack, this use case goes by "Pull deal and account state".